A logistics team is building an agent that reads a dense warehouse dashboard. They wrote a helper that caps screenshots at a fixed pixel count, and they want to know what limit to aim for with Claude's computer use tool.

Claude Opus 4.7 and later models form a high-resolution tier, and every model that supports `computer_toolset_20260801` belongs to it. These models accept an image up to 2,576 pixels on its long edge and up to 4,784 visual tokens in total, which is approximately 3.75 megapixels. Visual tokens are counted as `⌈width / 28⌉ × ⌈height / 28⌉`, with each factor rounded up.

The team should size screenshots against the visual-token limit instead of a pixel total. This Python check covers both limits:

```python
import math

def fits(width, height):
    tokens = math.ceil(width / 28) * math.ceil(height / 28)
    return max(width, height) <= 2576 and tokens <= 4784
```